More than a billion profiles and more than 60 million companies, written as "1B+ profiles and 60M+ companies", is the coverage that one Claude marketplace listing claims for its people and company search. The same listing adds job postings, contact enrichment and data on job changes, and describes the whole set as available "all by asking Claude." These figures come from the listing for Crustdata: B2B Contacts, Prospecting & Recruiting.